**Q: We're running Claude Tag's self-hosted Agent Proxy in our own network. I assumed that means it decides everything locally and Anthropic never hears about individual requests. Right?**

No, Anthropic is consulted on requests. The self-hosted Agent Proxy, which is in public beta, is a proxy you run in your network to carry the outbound traffic of Claude Tag sessions in a self-hosted environment. When a session sends a request over HTTP or HTTPS, the proxy first sends Anthropic a check, which is a description of that request. It forwards nothing until it has sent that check. The request is then forwarded from your network. One exception applies: requests to the Anthropic API itself can go through without their own check.